**Q: In Claude Managed Agents on Amazon Bedrock, an MCP tool call is paused waiting for the user to give consent. How do I unblock it, and can I still answer after interrupting?**

The pause comes from an `agent.mcp_elicitation` event, which means the MCP server needs a person to act. Show the request to the person, then send a `user.mcp_elicitation_response` event. The tool call waits until that answer arrives or until a `user.interrupt` reaches the thread.

Interrupting is not a way to postpone the question. Once the interrupt reaches the thread, the tool call ends with an error result, and the service applies no answer after it. A response sent later will not revive the call. In this beta API, the event occurs only on person-created sessions whose agent names a gateway taking the person's token.